The SDK error codes feature, added on November 4, 2026, gave Claude API developers a way to handle one cause of an error without parsing the response body. Every API error carried the API's error code, message, and details. Every error code had its own exception class, except in Go, where it had a constant. Using error codes required an update to the latest version of the SDK.